Noor administers the Identity Provider (IdP) at a manufacturing company. After tying IdP groups to roles in the company's Claude Enterprise organization, she lost her Owner access there, though she still controls the IdP itself.

The cause is group mappings: whoever configures them in Claude or Claude Console is downgraded to User unless they belong to a group mapped to Admin or Owner. Noor can fix it from the IdP by assigning herself to a group that maps to an Admin or Owner role. The last step depends on the provisioning mode. With just-in-time (JIT) provisioning, available for Team, Enterprise and Console organizations, she logs out and logs back in to regain access. With SCIM directory sync, which Team plans don't have, she asks another Admin or Owner to click "Sync" in the Organization and access settings, or she waits for the automatic sync cycle.